Lukas, a junior developer at a property management company, has written a server route to receive Zoom notifications about tenant meetings. Nothing has arrived yet, and he realizes that he never told Zoom where to send anything.

He has skipped the setup phase of the REST API + webhooks pattern, as laid out in the guide "Retrieve Meeting Details and Subscribe to Events" from the partner-built Zoom plugin for Claude (anthropics/knowledge-work-plugins). A webhook here is an HTTP event that Zoom sends to his server. Setup is a one-time job in the Zoom Marketplace portal, where he configures Event Subscriptions. He subscribes to events such as `meeting.started` and `meeting.ended`, provides his webhook endpoint URL, and gets the webhook secret token. Once that is done, the endpoint receives events for all meetings in the account, and his handler filters them by meeting ID.